A freelance web developer reads about a way of working in which an AI coding agent keeps going at a task over and over until it is finished. She wants to know whether Anthropic offers something like it for Claude Code, and who came up with the idea.

The plugin she is looking for is Ralph Loop. It lives in Anthropic's GitHub repository anthropics/claude-plugins-official, under `plugins/ralph-loop`. Ralph Loop implements the Ralph Wiggum technique, an iterative development methodology based on continuous AI loops that Geoffrey Huntley pioneered. The technique is named after the character from The Simpsons. In Claude Code, the plugin runs the loop inside the current session: she starts it once with the `/ralph-loop` command, and the same prompt is fed back to Claude until the work is complete.